**Q: Zoom Mail REST API: base URL, and which endpoint sends mail?**

The base URL of the Zoom Mail REST API is `https://api.zoom.us/v2/emails`. Sending is a POST to `/emails/mailboxes/{email}/messages/send`, where `{email}` is the address of the mailbox the message goes out from. The Zoom Mail reference in the partner-built Zoom plugin for Claude writes the full URL this way in its JavaScript send example:

```javascript
`https://api.zoom.us/v2/emails/mailboxes/${mailbox}/messages/send`
```

In that example the sending mailbox is `sender@company.zmail.com`, which fills the `${mailbox}` slot. Note that `/emails` appears only once in the complete URL, even though both the base URL and the listed endpoint path include it.